**Q: I'm new to this and curious about something. When Anthropic made Claude 2.1 good at long documents, what kind of training went into that?**

According to Anthropic's December 2023 article on long context prompting, Claude 2.1 was trained using large amounts of feedback on long document tasks that its users find valuable. The example Anthropic gave was summarizing an S-1 length document. The training data included real tasks performed on real documents. Anthropic named two aims for this training: Claude 2.1 was trained to make fewer mistakes, and it was trained to avoid expressing claims that were unsupported.